Help desk lead Fatima has a stubborn ticket from the marketing team. Their shared folder is on a drive that is always mapped and online before Claude Desktop on third-party (3P) starts on their Windows PCs. Claude edits documents in it fine, but every image-resizing script fails to reach the folder, even after the sandbox has restarted.

The folder sits below a DFS link, and that explains the symptom. The sandbox, the VM that runs the agent's code, normally mounts an attached network folder if the drive was mapped and reachable when it started. An attached folder below a DFS link is the exception: file tools work there, and shell commands can never reach it. Restarting changes nothing, so Fatima should have the team copy the relevant files to a local folder before running a script or build.